**Two ways a skill trigger test can pass**

Both an invocation and the absence of one can be the correct result when testing an Agent Skill's `description`. A prompt that the skill is meant to handle passes if the agent invoked the skill. A prompt that the skill should stay out of passes if the agent did not invoke it. Each eval query records which case applies in its `should_trigger` field, set to `true` for the first kind of prompt and `false` for the second.